When an organization's load check crashes in Claude Code, a policy mod has three cases to decide. Mods that aren't in the `user` tier should load. A user's mod that `next` hasn't been called for should lose only its hooks module, which takes `e.provides` from v2.1.326 or later. Anything left gets a refusal. These three lines form the `.catch` handler on `plugin.register`, where `checkMod` is the check function:

```javascript
export function register(on) {
  on('plugin.register', checkMod).catch(async ($, e, next) => {
    if (e.tier !== 'user') return next(e)
    if (e.provides && !next.called) return next({ ...e, provides: { ...e.provides, modules: [] } })
    return { refuse: 'Acme policy check failed, so this mod was not loaded' }
  })
}
```

Timeouts are the gap: don't count on this code for a check that overruns its time limit.